**`response.content` and the route to a `file_id`**

`response.content` is the starting point for locating files that an Agent Skill generated in a Claude Messages API call made with the Python SDK. First pick items of type `bash_code_execution_tool_result`. Next confirm that the item's `.content` has type `bash_code_execution_result`. Finally iterate that object's own `.content` list, whose `bash_code_execution_output` blocks each carry a `file_id` for use with the Files API.

```python
file_ids = []
for item in response.content:
    if item.type == "bash_code_execution_tool_result":
        content_item = item.content
        if content_item.type == "bash_code_execution_result":
            for file in content_item.content:
                file_ids.append(file.file_id)
```